Before a trial run, a branch manager asks a practical question: which of these vendor links has the plugin actually been tried with, and do her advisors have to switch them all on?

According to its README, Anthropic's Claude for Financial Advisors plugin was tested with nine partners: BlackRock, Charles Schwab, Addepar, Envestnet, iCapital, Orion, Wealthbox, Wealth.com and Zocks. That group is smaller than the full table of 23 connectors in the same README, so a vendor appearing in the table is not necessarily among those named as tested.

Her advisors do not need all nine. They choose which of these to connect during guided setup, which the `/onboarding` skill provides. An advisor who uses only Charles Schwab and Wealthbox can connect just those two.